**Status update: first afternoon of `passthrough` attribution**

At noon our Claude API gateway started sending a user profile ID for each company that buys API access from us. These profiles use `access_type` `passthrough`. Here is what we have seen and how we read it.

*Thread errors.* Some requests to continue message threads opened before noon returned `404`. That is the result of moving between a `passthrough` ID and no ID, or a different ID. The SDK thread helper replays the conversation in a new thread after the error.

*Smaller token counts.* Counts fell for several older conversations. After such a switch, a count can leave out earlier thinking blocks, which the API may also drop from the conversation. We confirmed that token counting requests carry the same ID as Messages requests, so that counting does not introduce a mismatch of its own.

*Rollback?* No. Conversations already under way are expected to show these effects when an ID is first sent, and the ID should be sent anyway.

*Coverage figure.* We are not publishing one yet. The usage report (Usage and Cost Analytics API, beta), grouped with `group_by[]=user_profile_id`, typically receives data within 4 hours, though the wait can reach 24 hours. A 30-day query was proposed and declined, since a long range may time out and would count traffic sent before noon.

*Next step.* We will pull a one-day range that starts after the launch and also group by `product`. Ignoring rows with a `null` `product` removes non-request usage, such as code execution container time, from the `null` `user_profile_id` row. Should that row be the only one present, the report may be leaving our profiles out, and we will turn to our own logs and the Claude Console **Logs** page.